Nadia leads a small team planning its MCP roadmap. One ticket covers server-initiated background jobs, another covers calls that go back and forth with the client for input. A teammate claims that the two designs are a single package.

SEP-2663, the MCP Tasks Extension proposal (Final status, created 2026-04-27), says otherwise. Its choice to allow unsolicited tasks, where a server returns a task handle on its own decision, happens to align with SEP-2322 (Multi Round-Trip Requests), but the two proposals are not coupled with one another.

Their input mechanisms are also distinct. A server that needs client input before returning a `CreateTaskResult` uses the multi round-trip flow on the original request. During task execution, it surfaces `inputRequests` through `tasks/get` and receives `inputResponses` through `tasks/update`. Nadia keeps the tickets separate and points both at the current MCP specification, because SEP-2663 omits changes made after finalization.